`mcp_authentication_failed_error` on the first run of the Sentry triage Managed Agents quickstart is one of three signs of the same problem. The others are a credential validation result of `invalid` and 403s inside tool results. Per the quickstart's CLAUDE.md, each means the Sentry organization is rejecting the user-bound MCP OAuth token because of SSO enforcement or a similar policy. This limitation is not specific to any one organization.